**No client credentials, no redirects, about 10 seconds**

A token endpoint that answers with a redirect, takes longer than about 10 seconds, or insists on a `client_id` and `client_secret` won't work with Claude Tag. Claude follows no redirects on this call, needs the exchange finished in that time, and sends no client credentials. The setup that fits is a single client, registered for Anthropic's issuer, that takes the JWT bearer grant with no client authentication. Access is then limited by verifying that every identity token belongs to your own organization, a step that Claude Tag's authorization server connection calls the subject check.